**Seconds between turns, minutes of cache life**

An agent loop on the Claude API typically sends its next turn within seconds, well inside the 5-minute default lifetime of the cache. The timing means that the bulk of each request is discounted. Repeated context at the start is charged at a read rate that varies from one Claude model to another, rather than at the input price. Freshly added content is charged 1.25x for being written to the cache. The feature behind this billing is prompt caching.